**Filling in a "which key encrypts what" table**

A developer of a music-notation editor maintains an internal table listing which stored items are encrypted with the company's own key. The organization set up customer-managed encryption keys (CMEK) yesterday, and she is about to tick a single box for its security statuses in claude.ai.

Those statuses are Security posture attestations, records of how the organization stands on a control, and they need two rows. With CMEK, Anthropic stores the comment (the written answer) encrypted with the customer's key. The fields, such as value, dates and account, are stored as well, but they are not encrypted with that key.

Timing needs a footnote. The key might not take effect as soon as it is set up, and any comment saved before it takes effect stays under Anthropic's key. That can include comments written yesterday, after setup.